**Anthropic Go SDK: detect a tool call and read its arguments?**

*Got `resp.Content` from the Claude API. How do I find tool calls and unmarshal their input into my struct?*

Each item in `resp.Content` is a `ContentBlockUnion`, a flattened struct that can stand for any kind of content block. Call `block.AsAny()` and type-switch on the result to get the actual variant, such as `anthropic.ToolUseBlock` for a tool call. On that variant, `variant.JSON.Input.Raw()` returns the tool input as a raw JSON string, which you convert to bytes and pass to `json.Unmarshal`.

```go
for _, block := range resp.Content {
    switch variant := block.AsAny().(type) {
    case anthropic.ToolUseBlock:
        var in struct {
            A int `json:"a"`
            B int `json:"b"`
        }
        if err := json.Unmarshal([]byte(variant.JSON.Input.Raw()), &in); err != nil {
            log.Fatal(err)
        }
    }
}
```